**Sealed Safety Data storage** is a setting on each workspace's Data retention page in the Claude Console (https://platform.claude.com/data-controls/retention). To take a workspace off a customer-owned bucket in Enterprise Frontier Safeguards (EFS, in beta), you can select another bucket under that setting, but talk to your Anthropic account team first. The alternatives are the **Anthropic managed** card and, if it is listed, the **Legacy ZDR** (Legacy Zero Data Retention) card. Then check **Safety Case and Transcript storage**, change it if it still shows the old bucket, and save.